**Four effects for a Zoom Video SDK session in React**

Running a Zoom Video SDK session inside React can be organized as four separate `useEffect` hooks. One initializes the SDK, a second joins the session, a third registers event listeners, and a fourth starts the local user's video. The Zoom plugin's React example, found in its session join pattern in anthropics/knowledge-work-plugins, is built this way. It imports `ZoomVideo, { VideoClient, Stream, VideoQuality }` from `@zoom/videosdk` and puts all four hooks in a component called `VideoSession`.

```typescript
export const VideoSession: React.FC<Props> = ({ topic, signature, userName }) => {
```